**GovCloud: if regular Amazon Bedrock lacks Resumable Messages there, does switching to bedrock-runtime get around it?**

Switching won't help. Resumable Messages, the beta that lets Claude pause a long turn and finish it in a later request using a resumption token, aren't available in AWS GovCloud on either Bedrock offering. The exclusion covers Amazon Bedrock and Amazon Bedrock (bedrock-runtime) alike. Outside GovCloud, both offer the beta, each with its own list of supported models. On bedrock-runtime there is one more condition: the feature works through InvokeModel only and not through Converse.